**Environment secret of a Claude Code self-hosted environment: when to replace it**

The environment secret, labeled an environment key in the claude.ai admin UI, is the credential that runner processes use with a Claude Code self-hosted environment (public beta on Team and Enterprise plans). Replace it in three situations: it may have leaked, it has been lost, or it is due for rotation. The first case follows its own path. A suspected leak calls for the suspected-compromise steps in the Claude Code "Deploy to production" guide, while a lost secret or a planned rotation uses the ordinary procedure of issuing a new key.